The XLSX prospect list produced by the lead-finder skill in Anthropic's Small Business plugin has 15 columns in a fixed order: Rank, Company, Why now, Contact, Contact route, Contact confidence, Fit score, Signal score, Reachability score, Total score, Size, Location, Signal source, Warm path, Notes. The skill's output template explains the arrangement this way: "The first six are what gets used; the rest is evidence."